**Are unsent customer details missing from a Claude API user profile response?**

*My parser checks whether `email_hash` exists as a key to decide if we supplied it. I figured fields we skip just get dropped.*

That check will always pass. In a Create User Profile (`POST /v1/user_profiles`) response, every field of `external_user_details` is present, and anything your platform did not send comes back as `null`. A request without `email_hash` and `name_hash` returns:

```json
"external_user_details": {
  "account_status": "active",
  "country": "US",
  "email_hash": null,
  "entity_type": "business",
  "name_hash": null,
  "onboarded_at": "2024-11-02T08:15:00Z",
  "reference_id": "user_12345"
}
```

Test for `null` rather than for the key. One exception applies: the whole `external_user_details` object is absent under the legacy `user-profiles-2026-03-24` and `user-profiles-2026-08-18` beta headers.